You cannot assume that every Claude API turn will combine server and client tools just because both are offered. If only your tools were called, return their `tool_result` blocks as usual. If only Anthropic-run server tools were called, their result blocks are normally present and you owe nothing; should that turn be suspended, as with `pause_turn`, send it again unchanged (requests that enable the beta Resumable Messages feature use the resumption token). Apart from that re-send step, the handler written for mixed turns already covers both cases.